Choosing a tool for tracing Claude requests comes down to one condition in Anthropic's account: the tool must be OpenTelemetry-compatible, and any tool that meets that condition works. For help with configuration, Anthropic points to setup guides provided by its partners. Both claims concern OpenTelemetry tracing on the Claude Platform, which Anthropic announced as generally available.